Should a case that ran too long in a Claude app eval get a zero? It should not. The case is failed, but a zero in the score column would hide the cause and blend it with real model mistakes. When the runner's hard limit on total time for the case fires, the outcome is recorded under the label timeout.